`model`, supplied at creation of a Claude Managed Agents dream, names the model that runs the dreaming pipeline, which rebuilds an agent's memory store from past sessions. Dreams are in research preview on the Claude API and support only these values:

- Fable: claude-fable-5-2, claude-fable-5-1, claude-fable-5
- Opus: claude-opus-5-6, claude-opus-5-5, claude-opus-5, claude-opus-4-8, claude-opus-4-7
- Sonnet: claude-sonnet-5-6, claude-sonnet-5-5, claude-sonnet-5, claude-sonnet-4-6
- Haiku: claude-haiku-5-5

In Python the argument reads:

```python
model="claude-opus-5-6"
```